Every month a pet supply shop runs out of the same dog food, and every month the manager's spreadsheet suggests ordering a little less of it. He cannot see why a popular item keeps shrinking on paper.

The inventory-planner skill in Anthropic's small-business plugin names this mistake in its gotchas reference: counting a stockout as zero demand. A stockout is a period when the item is sold out. The reference calls this the most damaging error in the whole skill, because it is self-reinforcing. The item ran out because it sells. The days with zero sales then drag down its velocity, meaning units sold per day. The next order is smaller, the item runs out sooner, and the cycle repeats.

The skill's remedy is to count only the days the item was in stock and treat the empty days as suppressed demand.